An unauthorized Xero entry is not by itself a reason to abandon the connector during a month-end close. Suppose `small-business:xero` is unauthorized but the business owner has a live Xero connection of their own: Claude is told to treat Xero as connected and use the owner's entry. Falling back to the "Xero not connected or not authorised" path is reserved for the case where no Xero entry works. The month-end-prep skill in Anthropic's Small Business plugin takes this from the rule named "One connector, two registrations" in `shared/connector-neutrality.md`.